**The grant-rfp-writer skill's 60-day calendar rule**

The grant-rfp-writer skill in Anthropic's Small Business plugin says to put each expiry in the organization profile on the calendar with at least 60 days of lead time. The rule covers SAM.gov registration, state charity registrations, insurance certificates, the audit and certifications. The skill backs it with a warning: "An expired SAM registration discovered on submission day has ended otherwise-winning bids."